**Code review: an immediate-stop script for Claude Platform on AWS**

A teammate submitted a script named `stop_now.sh`. Its stated purpose is to halt a work item (a unit of work in a self-hosted environment) at once, using the beta Stop Work endpoint on Claude Platform on AWS.

```bash
curl https://aws-external-anthropic.$AWS_REGION.api.aws/v1/environments/$ENVIRONMENT_ID/work/$WORK_ID/stop \
    -H 'Content-Type: application/json' \
    -H 'anthropic-version: 2026-10-21' \
    -H 'anthropic-beta: managed-agents-2026-04-01' \
    --aws-sigv4 "aws:amz:$AWS_REGION:aws-external-anthropic" \
    --user "$AWS_ACCESS_KEY_ID:$AWS_SECRET_ACCESS_KEY" \
    -H "x-amz-security-token: $AWS_SESSION_TOKEN" \
    -H "anthropic-workspace-id: $ANTHROPIC_AWS_WORKSPACE_ID" \
    -d '{}'
```

**Address and signing: approved.** The host is the regional `aws-external-anthropic.$AWS_REGION.api.aws`. The `--aws-sigv4` value ends in `aws-external-anthropic`, `--user` pairs the access key ID with the secret access key, and both `x-amz-security-token` and `anthropic-workspace-id` are present. This matches the AWS form of the call.

**Body: change requested.** The script's name promises an immediate stop, but `-d '{}'` asks for a graceful one. The only body parameter, `force`, is an optional boolean that falls back to `false` when it is omitted. An immediate stop without graceful shutdown needs `force` set to `true`, so the last line should read:

```bash
    -d '{"force": true}'
```

If a graceful shutdown is the real intent, the empty body is correct and the script should be renamed.

**Error handling: change requested.** The script ignores the response. Stop Work can return two specific error codes, `claude_code_key_creator_not_member` and `organization_on_hold`. Both arrive with HTTP status 400, so the status alone cannot tell them apart. The script should read `error.details.error_code` from the response body and print it. It should also allow for the general HTTP errors, which any method can return.